A city's parking-permit FAQ bot starts returning 400 errors right after its developer moves it to API version `2026-10-21` of the Claude Messages API. Suspecting the model, she swaps in another one, then a third. Every attempt fails the same way.

Changing models cannot help, because the cause is the `top_k` value in her request. From API version `2026-10-21` onward, the Messages API answers with a 400 error on every model whenever a request contains `temperature`, `top_p` or `top_k`. One of the three is enough to trigger it.

Rolling back is unreliable too. On earlier API versions, Claude 4.7 and later models and Claude Mythos Preview can return a 400 error for the same parameters. The fix is to delete all three from the request and to describe the desired style of answer in the prompt.